**Claude Code, claude.ai, Managed Agents and the Agent SDK under preserved thinking**

Claude Code, claude.ai and Claude Managed Agents need no preserved-thinking migration when they manage the conversation history. The Claude Agent SDK is exempt too when it manages the history, with one condition: the system prompt handed to it must stay the same. Preserved thinking, on models such as Claude Fable 5.2 and Claude Haiku 5.5, binds each `thinking` block to the conversation that produced it, and a migration removes an application's edits to content it already sent.